The `/hiring-review` skill in Anthropic's employment-legal plugin (claude-for-legal repository on GitHub) instructs Claude not to state restrictive-covenant rules or exemption rules from memory. Restrictive covenants are terms such as non-competes, and exemption rules decide whether a role is exempt or non-exempt. Every jurisdiction-specific call the skill makes is to rest on researched, cited sources that have been verified for currency, meaning checked to be still current.